**Q: My assumption is that an orchestration agent built from plugin-dev's template skips a failed phase and carries on with the rest. Correct?**

No. The Orchestration Agents template in plugin-dev's system prompt design guide (`system-prompt-design.md`, for agents that coordinate multiple tools or steps) tells the agent to attempt a retry when a phase fails, and then to report and stop. That is one of three edge cases it defines:

```markdown
**Edge Cases:**
- Phase failure: Attempt retry, then report and stop
- Missing dependencies: Request from user
- Timeout: Report partial completion
```

The other two cover different trouble. When dependencies are missing, the agent requests them from the user. When a timeout occurs, it reports partial completion.